HIPAA readiness, once enabled for an organization, rules out async tools in that organization's Claude Messages API requests. The wait tool's entry in `tools` is enough to make a request count as async, and so is a running result or a late result in `messages`. To get the request accepted, give every async call a single final result and remove the wait tool. Otherwise the API answers with a 400 `invalid_request_error` whose message includes `not available for HIPAA-configured organizations`.